**Looking up a batch a colleague submitted in the same Workspace**

You may need the `id` of a Claude Message Batch without having seen its create response. Walking through the batches in the Workspace reveals it, along with each batch's status. No paging code is required in Python, because the Anthropic SDK requests further pages automatically while you iterate. The feature to use is the list endpoint of the Message Batches API:

```python
import anthropic

client = anthropic.Anthropic()

for message_batch in client.messages.batches.list(limit=20):
    print(message_batch.id, message_batch.processing_status)
```